**I assumed a bad web tool setting in Claude Managed Agents would only surface once the agent tries to browse. Is anything checked earlier?**

Yes. The API validates the `web_search` and `web_fetch` settings when you create an agent and when you update one. It validates them as well on session create and session update, provided the request supplies `tools`.

Those requests check more than format and limits. A domain in `allowed_domains`, the list of the only hosts the tool can reach, is rejected if Anthropic's crawler is not allowed to access it, even when it is written correctly. The session also checks the configuration again when it first initializes the tool, and emits a `session.error` event if a previously accepted setting is no longer valid.